A research software engineer has been handed a single-cell project by a biologist colleague and wants to know the order in which to work, and where to turn when something breaks. The scvi-tools skill of Anthropic's Bio-Research plugin, a guide to deep learning-based single-cell analysis, sets out its use in five steps.

First, he identifies the appropriate workflow from the skill's model and workflow tables. Second, he reads the corresponding reference file, which holds detailed steps and code. Third, he uses the scripts in `scripts/`, whose purpose is to avoid rewriting common code. The last two steps deal with problems: installation or GPU issues are covered in `references/environment_setup.md`, and debugging is covered in `references/troubleshooting.md`. If the package won't install, he opens the environment file; if he needs to debug a run, he opens the troubleshooting file.